Bill Pieroni of DXC Technology told Anthropic, in its case study on DXC, that "Claude reasons in language a client can read, defend, and audit." In his view Claude also does a better job of flagging uncertainty and asks instead of guessing, which he called the behavior that regulated work like insurance demands. On safety, he said Anthropic "engineers safety into the model versus bolting it on as some kind of afterthought." The case study does not specify a Claude version.